**Q: Code review: this handler takes the incoming browser request and passes it to the Claude API untouched, headers included. It runs on our server, so is there anything to flag?**

Flag it. A request forwarded unchanged keeps the `Origin` header that the browser added, and the Claude API treats it as a request from a browser even though your server sent it.

Two checks apply only to requests with `Origin`: the requirement for the `anthropic-dangerous-direct-browser-access: true` header, and the block that some organization and workspace settings place on browser requests. Server-side HTTP clients normally don't add `Origin`, so an ordinary back-end call faces neither check. Ask the author to have the handler create a new request to the Claude API instead of relaying the original one.